Halfway through the growing season, chats in a vegetable-garden planner get very long. The developer wants months of bed layouts and seed choices condensed, while this week's exchanges about a slug problem stay exactly as the gardener and Claude wrote them.

Keep-tail compaction on the Claude API fits that goal. It uses on-demand compaction, in which the app asks the API for a summary, on the older turns only. The most recent turns are then sent after that summary, word for word.

The app sends the older messages to the Messages API with `"compaction": { "type": "summarize" }` and receives a compaction block. It places the block at the front of the history, ahead of the slug discussion. The feature is in beta on select models, including `claude-opus-5-6`, and requests need the beta header `compact-2026-09-04`.